A travel writer putting together a guide to regional rail passes wanted Claude to help find fare information online and pull the text out of the pages, so that she could stop copying it by hand. She looked in the Claude marketplace for something built for web data and found Firecrawl.

Firecrawl is a plugin listed in the Claude marketplace under the short description "Search and extract web data." Those two actions matched her two needs: searching finds the fare pages, and extracting takes their content out. To get the plugin, she used the "Add to Claude" link on its listing, which opens in a new tab. The listing is at claude.com/marketplace/plugins/firecrawl-connector.